**`inspection-to-capa` and incomplete traceability**

In Anthropic's Claude for Manufacturing plugin, the `inspection-to-capa` skill takes an inspection result or a suspect lot through to an 8D (eight-discipline) report. One of its edge cases covers incomplete traceability. The skill tells Claude that the suspect scope then widens and that the output says why. It also gives a prohibition: "Never narrow it to make the number look better."